# Worked Example: A FHIR Batch With Mixed Results

The fhir-developer skill of Anthropic's Claude for Healthcare plugin illustrates batch bundles with three unrelated operations: two reads and one create. A batch is a FHIR Bundle whose entries are each processed independently, so some may succeed while others fail.

```json
{
  "resourceType": "Bundle",
  "type": "batch",
  "entry": [
    {"request": {"method": "GET", "url": "Patient/123"}},
    {"request": {"method": "GET", "url": "Patient/999"}},
    {
      "resource": {
        "resourceType": "Observation",
        "status": "final",
        "code": {"coding": [{"system": "http://loinc.org", "code": "8480-6"}]}
      },
      "request": {"method": "POST", "url": "Observation"}
    }
  ]
}
```

The `type` value `batch` selects this behavior; the alternative value is `transaction`. All three entries contain a `request` with a `method` and a `url`. In this example the GET entries consist of nothing else, while the POST entry adds the `resource` to create.

The server answers with HTTP 200 OK and a Bundle of type `batch-response`:

```json
{
  "resourceType": "Bundle",
  "type": "batch-response",
  "entry": [
    {
      "resource": {"resourceType": "Patient", "id": "123"},
      "response": {"status": "200 OK"}
    },
    {
      "response": {
        "status": "404 Not Found",
        "outcome": {
          "resourceType": "OperationOutcome",
          "issue": [{"severity": "error", "code": "not-found"}]
        }
      }
    },
    {
      "response": {
        "status": "201 Created",
        "location": "Observation/789/_history/1"
      }
    }
  ]
}
```

Each operation got its own status. The first read returned Patient 123 with 200 OK. The second ended in 404 Not Found, and its error appears in `response.outcome` as an OperationOutcome, the resource that describes the problem, with severity `error` and code `not-found`. The create went through with 201 Created despite that failure. The overall 200 OK therefore coexists with a failed entry, which is the partial success that batches allow for independent operations. A successful transaction, by contrast, is answered with a Bundle of type `transaction-response`.